**Wrong organization name after a copy: look for a blocking profile**

After a data copy, the new device's account menu, at the bottom of the sidebar in Claude Desktop on third-party (3P), may name a different organization than the old device did. Where the organization uses the Enterprise Admin Console, the administrator's next move is to search for a managed profile that keeps the device off that console. Finding one leads to a two-part fix: the administrator removes the profile, and the user relaunches the app, signing in only if prompted.